**`roles[]` filter on List Users**

`roles[]` is an optional, repeatable query parameter of the Claude API's beta List Users endpoint, `GET /v1/organizations/users`. It keeps users whose `role` equals one of the supplied values, which are OR'ed together. The accepted values depend on the organization type. In a Console or API organization, this request returns admins and developers (curl's `-g` flag keeps the brackets literal):

```bash
curl -g "https://api.anthropic.com/v1/organizations/users?roles[]=admin&roles[]=developer" \
    -H 'anthropic-version: 2026-10-21' \
    -H "Authorization: Bearer $ANTHROPIC_API_KEY"
```